**What computer use and browser use each act on**

The computer use tool and the browser use tool are two Anthropic-schema client tools in the Claude API, which means that Anthropic publishes their schemas and trains Claude on them while your application executes each call. Computer use operates in a desktop environment by taking screenshots and controlling the mouse and keyboard. Browser use operates in your own browser environment, where it navigates, reads, and interacts with webpages.